**Pressing a Claude Code mod's button when its hotkey does nothing in VS Code**

A click, or Enter on a button that already has focus, is how you press a Claude Code mod's button in one environment where its hotkey has no effect. That environment is the VS Code extension, where buttons drawn by mods come without hotkeys. When troubleshooting dead hotkeys, check whether the drawing is showing in the extension.